Accustomed to copying a shared secret from the login console, a developer at a textile mill looks for one to hand to the team that runs the loom-monitoring agents.

The Keycloak client for a self-hosted Claude Managed Agents deployment is set up with the deployment's key set instead. In the realm that accepts the deployment's workload authorization grants, that client needs these settings:

* **Client authentication** is on.
* **JWT Authorization Grant** is the only flow.
* On the **Credentials** tab, **Signed JWT** is selected.
* On the **Keys** tab, the deployment's key set is imported as a **JSON Web Key Set**.

The developer needs the key set file before starting. The same key set is also pasted into **Validating public key** on the identity provider that represents the deployment, so it ends up in two places.